What a legal team must do about a vendor AI term depends on how far it sits from the team's playbook. A term outside the acceptable fallback should stop deployment until resolved and is escalated per the playbook (🔴 Critical). One outside the standard position yet within fallback needs a redline before signing (🟠 Significant). One worse than standard but within fallback can be flagged only for awareness (🟡 Note), and one matching or beating the standard position is 🟢 Aligned. The scale is that of vendor-ai-review, a skill in Anthropic's claude-for-legal repository.